A request inside a Message Batch can normally ask Claude for at most 128,000 output tokens. To go as high as 300,000, a developer sends the beta header `output-300k-2026-03-24`, which enables the feature called extended output (beta) on models whose output limits include a batches ceiling. The value being raised is `max_tokens`. C# and Go developers set it as `MaxTokens`, and developers using the Java or PHP SDK set it as `maxTokens`.